**An unfamiliar tool hit our Inference hooks server and no rule applied. What now?**

*I assumed we'd covered every tool our people use.*

Plan on it recurring. The AI security server, the HTTPS service Anthropic calls for allow or deny verdicts in a Claude Enterprise organization, will meet tool names it has never seen. Decide ahead of time which verdict an unmatched call gets, and write that fallback into the policy explicitly.

While you're in there, look at how your deny rules combine conditions. Have each one fire as soon as any single value matches. If a rule demands that, say, both `tool_name` and `tool_info.toolset_name` match, the call goes through whenever one of the two is different or absent.